`claude_project_id` gives the ID of the claude.ai project that contains a Compliance API remote session (Claude Enterprise only). The prefix is `claude_proj_`, or `chan_` in the new projects experience, whose sessions have the `product_surface` value `claude_projects`. It is `null` when the session is not in a project. A session that remains after its project in the new projects experience is deleted can also show `null`.